A balances-only commit in Tres Finance is a run of on-chain data collection that gathers current asset balances without transactions, selected by setting `balancesOnly` to `true` on the `triggerCommit` mutation. The mode is not free of writes. Tres still updates the per-wallet balance snapshots, and the only thing it skips is transaction ingestion. The `tres-data-collection-commit` skill in the TRES Finance plugin for Claude Code records this point as "Balances only ≠ no writes."